**Keys that loosen Claude Code Bash sandboxing**

`enableWeakerNestedSandbox`, `enableWeakerNetworkIsolation`, `allowAppleEvents`, `allowNestedUserNamespaces`, `allowNewRepositories`, `filesystem.disabled`, `network.allowAllUnixSockets` and `network.allowLocalBinding` are settings under `sandbox` that loosen Bash sandboxing in Claude Code. Setting each of these eight keys to `false` in an organization's managed policy keeps it turned off, as this fragment of a `managed-settings.json` file shows.

```json
{
  "sandbox": {
    "enableWeakerNestedSandbox": false,
    "enableWeakerNetworkIsolation": false,
    "allowAppleEvents": false,
    "allowNestedUserNamespaces": false,
    "allowNewRepositories": false,
    "filesystem": { "disabled": false },
    "network": {
      "allowAllUnixSockets": false,
      "allowLocalBinding": false
    }
  }
}
```